Anthropic expects that each new way it launches for people to interact with Claude can bring new types of potential harm. The kinds it names are the generation of misinformation, objectionable content, and hate speech, along with other misuses. This expectation is part of Anthropic's approach to user safety, under which it is investing in additional safety features while it continues to release new products.